An admin of a third-party (3P) Claude Desktop deployment may see the `otlpHeadersHelper` script, the `credential_process` of an AWS profile, or a plugin hook run although the user never sent a message. The explanation is that Claude Code can begin running while the person is still typing. The Code tab already behaved like this, and v19.56994.1 extended the behavior to tasks on 2026-12-22.